Permission modes in Claude Code vary with how the session runs. A cloud session, which runs on a cloud VM, offers three: Accept edits, Plan, and Auto. A local session in the terminal offers all modes. A local session with Remote Control, which runs on your machine while you chat from elsewhere, offers Manual, Accept edits, Plan, or Auto when you use it from claude.ai and the mobile app.